A desktop developer at a tutoring startup has installed the Zoom plugin for Claude and wants help writing a custom video app for Windows in C++. She looks for a slash command dedicated to that platform and finds none she can call directly.

The guidance she needs lives in the `video-sdk/windows` skill, part of the partner-built Zoom plugin in Anthropic's knowledge-work-plugins repository on GitHub. It covers development with the Zoom Video SDK for Windows in C++. Its front matter marks it as not user-invocable and lists trigger phrases:

```yaml
name: video-sdk/windows
user-invocable: false
triggers:
  - "video sdk windows"
  - "windows video sdk"
  - "video sdk raw data windows"
  - "windows custom video"
  - "c++ video sdk"
```

Her topic corresponds closely to two of those listed triggers, "windows custom video" and "c++ video sdk".